**Q:** With most APIs I make the request and then read the reply. So for a Claude Managed Agents session with custom tools, I post the user's prompt and afterwards subscribe to events, yes?

**A:** Reverse those steps. In a basic Python streaming loop that handles custom tools, open the event stream first, then send the `user.message` event while the stream is live. The simplest way to guarantee the order is to put the send inside the `with` block:

```python
with client.beta.sessions.events.stream(session.id) as stream:
    client.beta.sessions.events.send(
        session.id,
        events=[{
            "type": "user.message",
            "content": [{"type": "text", "text": "Run the test suite."}],
        }],
    )
    for event in stream:
        ...  # handle agent.custom_tool_use and status events
```

A stream can also fail, or end without an error before the turn is over, so reconnect until you read the status that ends the turn.